A Ruby project can contain more than `.rb` files, so it matters which other extensions a code intelligence tool handles. Besides `.rb`, files ending in `.rake`, `.gemspec`, `.ru` and `.erb` are covered by one Claude Code plugin that brings in the Ruby Language Server, making five extensions in total. That plugin, found in the Claude marketplace, is Ruby LSP.